Which currency a report uses, where its foreign exchange (FX) figures come from and as of what date, which time zone applies and where the calendar cutoffs fall are settings that one skill in the Business Context Skills - Automations.app plugin specifies. The Claude marketplace listing says incompatible metrics are not silently combined in the process, and it names the skill business-context-currency-timezone.